**Q: I assumed that once human review is off for our requests, the Claude Messages API just accepts them. Why am I seeing a 400 about an exemption?**

Having human review off also requires Anthropic's approval. `POST /v1/messages` answers with HTTP 400 and the code `human_review_exemption_not_approved` when human review is off for the request and that approval is missing. The approval is checked for the user profile that the request names. When no profile is named on the request or attached to the workspace, it is checked for the organization instead.

To get past the error, name an approved user profile (the `anthropic-user-profile-id` header carries a user profile ID), use a workspace where human review is on, or contact Anthropic support.